When an update to the Claude Code Agent's CDK stack fails, the recommended order is to look at what happened first and to roll back afterward if that turns out to be necessary. Both steps use the CloudFormation commands of the AWS CLI against the stack name `claude-code-dev`:

```bash
aws cloudformation describe-stack-events \
  --stack-name claude-code-dev

aws cloudformation rollback-stack \
  --stack-name claude-code-dev
```

This advice appears under "Stack Updates Fail" in `infrastructure/README.md` of riv2025-long-horizon-coding-agent-demo, an archived Anthropic repository that was built for the AWS re:Invent 2025 demo and is no longer maintained.